**Getting every review finding double-checked**

Priya leads a backend team and asks Claude Code to review large pull requests. The reviews list a dozen possible bugs, and she has been pasting each one back in to ask whether it is real.

Nested subagents fit this job. A subagent in Claude Code is a specialized assistant that works in its own context window and returns a summary, and by default it can spawn subagents of its own, up to three layers below the main conversation. Nesting suits a delegated task that itself splits into parallel subtasks. Priya can hand the review to a reviewer subagent that dispatches one verifier subagent per finding. The reviewer is the first layer and the verifiers are the second, so the arrangement stays inside the default limit of three.